**I see `kms:Decrypt` on the EFS ingest role. Can the role that writes data also read it back or delete it?**

Its policy grants neither getting nor deleting objects. The Enterprise Frontier Safeguards (EFS) role `anthropic-efs-${RoleDigest}-ingest`, where `RoleDigest` is the stack's 20-character role-name parameter, is how Anthropic writes retained data to a customer-held S3 bucket. Its S3 actions are these:

```yaml
Action: ["s3:PutObject", "s3:AbortMultipartUpload", "s3:ListMultipartUploadParts"]
```

They apply under `slab/`, `media/`, `safeguards-data/slab/` and `safeguards-data/media/`. A second statement, `EncryptThroughS3`, allows `kms:GenerateDataKey` and `kms:Decrypt` on the KMS key that encrypts the bucket. That is a permission on the key only; the policy contains no `s3:GetObject` and no `s3:DeleteObject`.